**A colleague told me that even if I hand the S&P Global funding-digest skill my own list of household-name companies, it still validates each one. Is that true?**

Your colleague is correct. The funding-digest skill in the partner-built S&P Global plugin adds user-supplied companies to the company universe directly, but it still runs them through pre-validation triage. That triage uses `get_info_from_identifiers` to check whether each name resolves and whether the company is operating. The skill's instruction is "Never skip validation", and its stated reason is that even well-known brand names can fail silently.